The `initial_events` array lets one request both create a Claude Managed Agents (beta) session and define its outcome, a rubric-graded goal. The event and its rules are unchanged from the two-call approach. The whole create fails with a 400 if the array contains more than one `user.define_outcome` or one that lacks a `rubric`. In Python:

```python
session = client.beta.sessions.create(
    agent=AGENT_ID,
    environment_id=ENVIRONMENT_ID,
    initial_events=[{
        "type": "user.define_outcome",
        "description": "Build a DCF model for Costco in .xlsx",
        "rubric": {"type": "text", "content": RUBRIC_MD},
    }],
)
```